"Tell me everything about the warehouse move," a facilities manager typed into his company's "Ask Your Org" project, and then waited longer than he liked. That project is Claude's enterprise search, available on Team and Enterprise plans, which looks across the work tools a user has connected.

Slow responses there have three possible causes: searching many large data sources takes time, the network connection may have problems, or the connected services may be under high load. His broad question ran against every connected tool, so the remedies concern how he asks. He can narrow the scope of the search, search one tool at a time, and say more exactly what he wants. A better request would be: "Search Slack for discussions from last week about the warehouse move date." Google Drive can follow as a separate question.